**Post-incident review (hypothetical): a retired SPIRE key that Anthropic still trusted**

*Background.* A team federates its SPIRE trust domain with the Claude API through Workload Identity Federation. Its OIDC Discovery Provider cannot be reached from the public internet, so `discovery` mode was unavailable. The federation issuer was registered with `"jwks": {"type": "inline", "keys": [...]}`, using the `keys` array returned by this command:

```bash
curl https://oidc-discovery.prod.example.com/keys
```

*Finding.* The inline JSON Web Key Set (JWKS) contained signing keys that SPIRE had replaced weeks earlier. The team's script only appended keys.

*Cause.* The team assumed that Anthropic would refresh the key set from `issuer_url`. In `inline` mode Anthropic never attempts to reach that URL. It only compares it with the `iss` claim of the JWT-SVID, the token that the workload presents. A stale key left in an inline JWKS stays trusted indefinitely, and SPIRE rotates JWT signing keys every 24 hours by default, on the `ca_ttl` schedule.

*Corrective actions.*

1. Each rotation now follows a fixed order. The new key is added before workloads begin presenting it. The superseded key is removed once tokens signed with it have expired.
2. SPIRE Server gets a BundlePublisher plugin with `format = "jwks"`, which pushes the JWT signing keys to external storage at every rotation. The team chose `aws_s3`; `gcp_cloudstorage` and `k8s_configmap` are the other options.
3. A team-owned job then updates the issuer's inline keys through Anthropic's Admin API, as a separate second step.
4. If the discovery provider is ever made public, the issuer should use `discovery` mode, in which Anthropic fetches the keys.